`memories.delete` is the call that removes one memory from a Claude Managed Agents memory store. A memory store, in public beta, is a workspace-scoped collection of small text files that persists across sessions, and each file is a memory. The call runs host-side, from your own application code, and identifies its target by the memory's `mem_...` ID, with the store ID passed as `memory_store_id`. In the Python SDK, where `mem` is a memory object and `store` is its store:

```python
client.beta.memory_stores.memories.delete(mem.id, memory_store_id=store.id)
```

The SDK adds the `agent-memory-2026-07-22` beta header automatically.